Mei, a release engineer, finds an old team note: "Cloud reviews break during upload when you check out a fetched commit directly." She tries it on a recently updated laptop and gets a clear refusal instead, so she wonders whether the note was wrong.

The note described earlier behavior of ultrareview in Claude Code, the review started with `/code-review ultra` or `claude ultrareview`. The checkout in question has commits but no branches or other refs, a detached HEAD only. Before v2.1.221, Claude Code attempted to review every tracked file in such a checkout, and the upload failed. The repository travels as a git bundle, which Claude Code can't build without refs.

From v2.1.221, Claude Code refuses before the cloud session starts with `Your checkout has no branches (detached HEAD only), which cloud review can't bundle`. Mei creates a branch with `git checkout -b <name>` and reruns the review.